**Q: Skill IDs for Excel, PowerPoint and PDF with Claude? I guessed "excel" and "powerpoint".**

The IDs match the file formats. The Claude Cookbook notebook "Claude Skills for financial applications" (October 15, 2025) uses `xlsx` for Excel workbooks, `pptx` for PowerPoint presentations and `pdf` for PDF documents. These are Anthropic's document Skills, and the notebook requests each with `"type": "anthropic"` and `"version": "latest"`. In its Python code, which requires the Anthropic SDK 2.0.0 or later, the three specifications are:

```python
[{"type": "anthropic", "skill_id": "xlsx", "version": "latest"}]
[{"type": "anthropic", "skill_id": "pptx", "version": "latest"}]
[{"type": "anthropic", "skill_id": "pdf", "version": "latest"}]
```

Only the `skill_id` value changes from one document type to the next.